**Whether a meeting was declared internal when the Claude Meetings assistant started**

A member's app can state, on starting the Claude Meetings assistant, that all people in the meeting belong to the organization, either because the member confirmed this or because the app checked the invitation. Calendar-based (`scheduled`) starts and starts that the app sent on its own always record false, so a false value there says nothing about who attended. Anthropic's Compliance API keeps this true-or-false value in `attested_internal`, a field of `meeting_assistant_started` activities from `GET /v1/compliance/activities`.